`Anthropic::MessageCreateParams.new` accepts arguments that would otherwise go straight to `anthropic.messages.create`, such as `max_tokens`, `messages` and `model`, and holds them in one object. The Anthropic Ruby SDK lets that object be expanded into the call with Ruby's double splat (`**`). The result is equivalent to passing the arguments inline.

```ruby
anthropic = Anthropic::Client.new
params = Anthropic::MessageCreateParams.new(
  max_tokens: 1024,
  messages: [Anthropic::MessageParam.new(role: "user", content: "Hello, Claude")],
  model: Anthropic::Model::CLAUDE_OPUS_5_6
)
anthropic.messages.create(**params)
```